**Naming who receives your code in a sandboxed scan**

A sandboxed vulnerability scan from a Linux shell has to be told which provider your code goes to. If you're on a paid plan or the Anthropic API, the value is `anthropic`. Microsoft Foundry users choose `foundry`, Amazon Bedrock users choose `bedrock`, and Google Cloud's Agent Platform (formerly Vertex AI) is `vertex`. The value goes after `--provider` on the `claude-security` command from the Claude Security plugin for Claude Code:

```bash
claude-security --provider vertex
```